**A colleague took the course on a personal account**

Suppose Priya, a current member of your organization, enrolled in a course on Claude Academy while signed in to her personal account, and hadn't earlier brought that course over from Skilljar (the former course site). Her enrollment counts toward the personal account. If she moves it to your organization, it counts there. Only enrollments that count toward your organization and belong to current members appear in the Admin API's `GET /v1/organizations/academy/enrollments`.